# API spans and SDK spans in a Messages trace

`anthropic.messages.create` (server), `anthropic.model_request`, and the tool spans for server tools and MCP connector tools that the API runs all come from the Claude API. The server span is the parent of the other two kinds in an OpenTelemetry trace of a Messages API request.

`anthropic.messages.create` (client), `anthropic.messages.tool_runner`, and `anthropic.custom_tool_use` come from the Anthropic SDK in your application. The last two cover the tool runner helper and the custom tools that it runs. This second group appears only after you set up SDK tracing.